**I rebooted my Linux box and can't find the records from my knowledge-wiki run anymore. Where were they saved, and how do I keep them next time?**

By default the knowledge-wiki quickstart in anthropics/claude-quickstarts writes run records to a new folder under your system's temporary directory. On Linux that location is `/tmp/knowledge_wiki-<uid>/runs/`, and the folder is readable only by you. Most systems clear the temporary directory when the machine restarts, which would explain the missing records. To keep them somewhere lasting, set `COOKBOOK_RECORDS_DIR` to a location of your choice.